A graduate student migrating a lab's simulation code worries about odd constructs that nobody anticipated. She doesn't want a whole batch of files to halt each time one appears. The Claude Code Migration Kit from Anthropic addresses this in `CLAUDE.md` with the rule "Unknown is an answer."

It applies when neither the rulebook (`migration/RULEBOOK.md`) nor the gap inventory (`migration/inventory.tsv`) decides a question. In that case Claude is told to translate to the most conservative representation the target language offers, leave a greppable TODO marker, meaning one that a text search can find, and keep moving.

The file's reasoning is one sentence: "A searchable artifact beats a stalled batch." The student can search the translated output for the TODO markers afterward and see each place where a question was left undecided.